**How to Check a Zoom Web Client View App Up to Its First Join**

These steps follow the Meeting SDK Web Client View preflight runbook in the Zoom plugin, a partner-built Claude plugin in Anthropic's knowledge-work-plugins repository.

**Establish what you are building.** Make sure the app embeds meetings through the Meeting SDK's Web Client View. A project that only uses a REST `join_url` is not this path. Begin on the default/full UI, and hold custom UI work until join and start are stable.

**Gather the credentials.** The runbook requires:

- the Meeting SDK app credentials, which are a Client ID and Secret;
- a Meeting SDK signature/JWT generated by your backend;
- the meeting identifiers, `meetingNumber` and password;
- a ZAK, a credential for host start flows, when needed.

**Compare your code with the lifecycle order.** The app should do these four things in sequence:

1. Initialize the SDK and register event handlers.
2. Authenticate the SDK session or token.
3. Join or start the meeting or webinar, using credentials that suit the role.
4. Handle in-meeting events, along with network and media state updates.

**Run the quick probes.** The runbook gives three short tests. First, confirm that initialization and authentication succeed before any attempt to join or start, which matches the order of steps 1 to 3 above. Next, confirm that the join or start flow completes once on the target platform, with no stale state. Finally, check that the core media controls for audio, video and share respond to the expected events.